The path `/v1/organizations/analytics/` holds four legacy Claude Enterprise reports beside the newer beta `/usage` and `/cost` endpoints. Their names are `usage_report`, `cost_report`, `user_usage_report` and `user_cost_report`. All four have the limits of the newer endpoints: an earliest date of 2026-01-01, a lookback of 456 days, and a data delay of 4 to 24 hours. They therefore offer nothing extra for same-day reads or for data from before 2026.